On a game studio's build team, Aisha sees her Claude Code bottom bar blame the latest prompt cache miss on a changed system prompt. She would like to know whether the length shifted by a few letters or by thousands.

Claude Code supplies that figure in the JSON it sends to a status line script on stdin. When `system_prompt_changed` is among the `causes` in `prompt_cache.last_miss_cause`, the object also contains `system_char_delta`, the change in the system prompt's length. The unit is characters, not tokens. The object needs Claude Code v2.1.260 or later, and it is `null` before the first miss or when no cause was identified for the latest one. Aisha's Python script prints the field only when it is present:

```python
import json, sys

data = json.load(sys.stdin)
cause = data.get('prompt_cache', {}).get('last_miss_cause') or {}
if 'system_char_delta' in cause:
    print(f"system prompt: {cause['system_char_delta']} chars")
```